# Anatomy of a skill usage row in the Claude API

The Get Skill Usage endpoint, `GET /v1/organizations/analytics/skills`, is one of the Claude API's beta organization analytics endpoints. It reports how an organization's members use skills. It is available to organizations on a Claude Enterprise plan and requires an API key with the `read:analytics` scope.

A response holds a `data` array of `BetaAnalyticsSkillActivity` rows. Each row carries a separate metric object per product: `chat_metrics` for claude.ai, `claude_code_metrics` for Claude Code, `cowork_metrics` for Cowork, and `office_metrics` for Office Agent. The Office object is divided further by application into `excel`, `outlook`, `powerpoint` and `word`.

The counters `distinct_user_count` and `invocation_count` share a strict definition of use. A skill is used only when it is explicitly activated: the model invokes it, or the user invokes it through its slash command, and its instructions are read into context as part of that activation. A skill that is only installed or listed as available adds nothing to these counters. The same holds when its content arrives in context some other way, such as being preloaded, injected by a hook, or read as a plain file.

Two descriptive fields say how a skill is shared and where it came from. `share_status` applies to claude.ai only and is `private`, `organization` or `public`; `filter[]=share_status:organization` narrows results to one value. It is null for skills used only in Claude Code or Office, which have no per-skill share status, and when share-status reporting is not yet available for the organization. `plugin_id` identifies the plugin that the skill came from, in the form that the Plugins API returns. It is null when the plugin isn't known and for Anthropic's plugins.